### Is `error.type` specific enough for oversized transcript pages?

**Q:** I was taught to branch on the HTTP status plus `error.type` and ignore everything else. Does that work for the Claude Compliance API's "transcript page too large" failure?

**A:** Not for this one. Status and type are part of the API contract, but here they are 400 and `invalid_request_error`, the same pair that an unknown query parameter or a malformed file ID produces. The message text is also a poor key, because it might be reworded. Check the error code in `error.details.error_code` instead. In Python, with the JSON body parsed into `body`:

```python
details = body["error"].get("details") or {}
too_large = details.get("error_code") == "transcript_page_read_limit_exceeded"
```

Not every error response carries a code, so read `details` defensively, as above.